**Invoked skills compared with the scheduled agent in regulatory-legal**

The regulatory-legal plugin in Anthropic's claude-for-legal repository does its work in two modes. Interactive skills run when a user invokes them, while working a matter. Scheduled agents run on a timetable and cover what moves when nobody is looking.

| | Interactive skill | Scheduled agent |
|---|---|---|
| Example | `/regulatory-legal:reg-feed-watcher` | reg-change-monitor |
| Starts | When invoked | Weekly by default, daily if the regulatory environment is active |
| Output | A report of what's new in the feeds now | A posted digest |

The reg-change-monitor agent filters the feeds by the materiality threshold, the user's definition of what counts as material, learned during cold-start setup. It also flags changes against the policy library.

Other invoked skills have their own conditions. `/regulatory-legal:policy-diff [reg]` diffs one specific regulatory change against indexed policies, and falls back to pasted text when the policy library isn't connected. `/regulatory-legal:matter-workspace` manages matter workspaces through the options new, list, switch, close and none, and it is for multi-client private practice only.

The plugin's configuration and practice profile are stored in a file that survives plugin updates, so setup runs once:

```
~/.claude/plugins/config/claude-for-legal/regulatory-legal/CLAUDE.md
```

That profile improves with use. Skills say when an output relied on a default that should be tuned, and the user can re-run setup, edit the file or tell a skill to record a new position.

A second comparison concerns a sibling plugin. The README describes regulatory-legal as the automated version of privacy-legal's `reg-gap-analysis` and recommends pairing them: "this one watches, that one deep-dives." It locates the plugin's value in materiality filtering, because everything is "technically a regulatory change."